**Q: I assume a deny rule guarantees that my `.env` never goes out as editor context when the Claude Code CLI is hooked up to VS Code. Right?**

A deny rule is the right tool, but it isn't a guarantee. While the Claude Code CLI is connected to VS Code, each prompt carries your editor selection and the active file's path. To exclude a sensitive file such as `.env`, add a `Read` deny rule for its path in your Claude Code permission rules.

Claude Code applies that rule to the selected text and to the open-file notice on a best-effort basis. To limit what is sent for all files rather than one path, turn off both the **Attach Selection** and **Attach Open File** settings.